Each time an agent on a self-hosted Claude Managed Agents server needs a model reply, the conversation so far, with its prompts, tool inputs, and tool results, goes to one configured service. That service is called the inference provider. The choice of provider also decides whether the server connects directly to Anthropic, which happens with a single provider, the default: the Claude API.